`/rewind` in Claude Code gained a new ability in version 2.1.191: it supports resuming a conversation from before `/clear` was run. A user who has run `/clear` can therefore use `/rewind` to return to the conversation as it stood ahead of that command and carry on from there.